The summary has just appeared at the end of Ravi's desktop cleanup in Claude Desktop. He is a self-employed electrician, and among hundreds of screenshots were a tax form and a signed contract. He is tempted to close the window and move on.

A quick check should come first. The summary includes a "Cleaned up" list of what Claude removed, and Ravi should confirm that it contains only real junk. He should also open a file or two in the new folders to make sure they landed where he would look for them.

How much care he takes should match the stakes. For the screenshots, a skim is enough. The tax form and the contract deserve a closer look before he calls the job done.